From April 30, 2026, a request larger than the standard 200k-token context window returns an error on Claude Sonnet 4.5 and Claude Sonnet 4, even if it carries the old long-context beta header. The fix is to move to Claude Opus 4.6 or Claude Sonnet 4.6, where a 1M token context window needs no beta header and comes at standard pricing. The cause is the retirement, for Sonnet 4.5 and Sonnet 4, of the 1M token context window beta, `context-1m-2025-08-07`.